**Do I have to trim a Managed Agents session myself?**

*First project with Claude Managed Agents! My agent will refactor a big repo over many turns, and I'm worried about the history outgrowing the context window. Should I write trimming logic or flip some flag?*

There is no flag to flip. In Managed Agents, compaction (replacing older conversation content with a concise summary) is always on, and it compacts the session's conversation history so that it fits the context window. Support for it is in beta.

The opt-in steps you may have seen elsewhere, the `compact_20260112` edit in `context_management.edits` and the `compact-2026-01-12` header, belong to the Messages API. A Managed Agents session compacts without them and emits an `agent.thread_context_compacted` event each time it does.